A change of exactly zero counts as positive on KPI cards built with Anthropic's `/build-dashboard` skill: it reads `+0.0% vs prior period` and takes the class `kpi-change positive`. Only values below zero get `kpi-change negative`, and those receive no `+` prefix. Every change is rounded to one decimal with `toFixed(1)`. This display logic belongs to the `renderKPI` function, which the skill supplies as part of the data plugin in the knowledge-work-plugins repository.

```javascript
changeEl.className = `kpi-change ${pctChange >= 0 ? 'positive' : 'negative'}`;
```